A stated billing basis accompanies every cell of a Claude cost walk, the search that probes model and effort pairings one at a time for a cheaper passing configuration. The basis names the accounting behind the cost, for example the eval harness's ledger or Claude API billing. It is recorded because the two can count cache reads and writes differently. Among the figures a walk yields, ratios between cells costed on the same basis are more robust than absolute amounts.